**Which Claude model do I need if I want cited answers?**

*I'm new to the Claude API and want answers that point back to my documents. Is there a special citation model I have to select?*

No special model is needed. Citations, the Claude API feature that returns the exact document passages supporting each claim, are available on every Claude model. Choose the model that suits your task and turn citations on in the document block of a Messages API request. This Python SDK example uses `claude-opus-5-6`:

```python
client = anthropic.Anthropic()

response = client.messages.create(
    model="claude-opus-5-6",
    max_tokens=1024,
    messages=[{
        "role": "user",
        "content": [
            {
                "type": "document",
                "source": {
                    "type": "text",
                    "media_type": "text/plain",
                    "data": "The grass is green. The sky is blue.",
                },
                "citations": {"enabled": True},
            },
            {"type": "text", "text": "What color is the grass and sky?"},
        ],
    }],
)
```

Supported models include `claude-sonnet-5-6` and `claude-haiku-5-5`, among others.